An underwriter at a health plan spends his mornings cleaning up employer spreadsheets by hand, while quotes already sent to brokers sit without follow-up. He asks whether any insurer has automated those two chores.

Curative has, with an agent named Brad. Anthropic's November 10, 2026 article describes Brad as a Claude Opus-based agent that helps sell Curative's health plan to employers, mainly through brokers. Brad follows up with brokers on each quote. It also helps underwriters move faster by pulling employee data out of the spreadsheets they used to scrub by hand.

Brad works the employer side of the business and is distinct from Gwen, the Curative agent that negotiates contracts with medical providers.